**`{ "type": "inline", "keys": [...] }`**

This `jwks` value registers a Workload Identity Federation issuer on Claude Platform with public keys you provide. Put in `keys` the array of JWK objects from the JWKS document, without the wrapper object around it. Suitable cases are air-gapped environments, self-managed Kubernetes clusters with cluster-internal issuer URLs, and explicit control over key rotation. Nothing refreshes these keys automatically. Once the identity provider rotates its signing keys, all token exchanges fail signature verification until you update the issuer configuration with the new JWKS.